Turning meeting recordings into answers, follow-ups, prep, patterns and shareable work product is the stated purpose of one plugin in the Claude marketplace. The recordings in question come from Grain, and the plugin is named Meeting Memory by Grain. That description is the listing's own, and the listing is located at claude.com/marketplace/plugins/meeting-memory-by-grain.